**Q: I maintain code in one of the MCP SDKs and have a question about how that SDK is governed. I was going to take it to the Governance WG. Right place?**

Take it to the SDK Working Group instead. In the Model Context Protocol project, per-SDK governance is owned by the SDK Working Group and is listed as out of scope for the MCP Governance Working Group. The Governance Working Group handles project-wide matters, such as the governance documentation under `docs/community/` and the framework that all Working Groups and Interest Groups inherit. The two groups do have a point of contact: they coordinate on the boundary between project-wide governance and per-SDK governance. A question that concerns only how one SDK is governed stays with the SDK Working Group.